The reference page "IAM actions for Claude Platform on AWS" might not list every action that Enterprise Frontier Safeguards (beta) setup needs. In a custom IAM policy, allow the `aws-external-anthropic` storage, program, workspace-policy and compliance actions even if that page omits them. Examples include `RegisterAccountExternalStorage`, `GetAccountPrograms`, `UpdateAccountWorkspacePolicy` and `UpdateComplianceSettings`, each allowed on `Resource: "*"`.